What should replace the sixteen-digit timestamps that a ferry operator's timetable bot saved for each revision of its Claude instruction folder? The team is leaving the `skills-2025-10-02` beta and wants valid values.

The folder is a custom Agent Skill, and those numbers are the beta's epoch-microsecond versions. A Skill reference in a Messages request accepts a version ID, `latest`, or, for Anthropic Skills, the catalog version. For the bot's custom Skill, store the version's `id` or use `latest`. This is the `container` value with a pinned ID in the Python SDK:

```python
container = {
    "skills": [
        {
            "type": "custom",
            "skill_id": "skill_01AbCdEfGhIjKlMnOpQrStUv",
            "version": "skver_01AbCdEfGhIjKlMnOpQrStUv",
        }
    ]
}
```

The request also needs the code execution tool. Pinning suits production, because with `latest` a version uploaded by anyone in the workspace immediately changes what runs.